A plugin version can fail the checks of Anthropic's directory without the submission being rejected. In that case the remedy is a new commit: fix the problem and push to the branch that the directory tracks for the plugin. Left alone, the directory finds that commit at its next scheduled check. To avoid the wait, open the plugin's page in the developer portal at claude.ai/directory/manage and select **Check for new commits**.